**What decides which Claude API version the Python SDK talks to? The install date? The model I pick?**

The deciding factor is the SDK's major version, the first number in a release such as 2.0.0. Each major version of the Anthropic Python SDK uses whichever Claude API version was current at the time that major version was released. The day you ran `pip install anthropic` isn't the reference point, and the rule doesn't involve the `model` argument. For example, 2.0.0 is the first release to use `2026-10-21`. To work out where an application stands, read the first number in the output of this check:

```python
import anthropic

print(anthropic.__version__)
```